While tidying his dotfiles, Ravi finds a Chrome-related line in `~/.claude.json` that he is sure he never typed. He wonders where it came from and how to change it without hand-editing the file.

The line is Claude Code's global config key `claudeInChromeDefaultEnabled`, which decides whether interactive CLI sessions begin with Chrome integration on. Claude Code writes it in response to two actions: turning Chrome on by default from the `/chrome` command, or answering the "Claude in Chrome extension detected" dialog. Either would account for an entry like this one:

```json
{
  "claudeInChromeDefaultEnabled": true
}
```

To change it from a menu, Ravi types `/config` in Claude Code and looks for the entry labeled **Claude in Chrome enabled by default**.